**Q: Where does prompt caching come up in the Claude Academy Vertex AI course? Images too?**

Both are in "Features of Claude", a module of the Claude Academy course "Claude with Google Cloud's Vertex AI". It covers four features: extended thinking, image support, citations and prompt caching.

Prompt caching takes up three lessons, titled Prompt caching, Rules of prompt caching and Prompt caching in action. Extended thinking, Image support and Citations have one lesson each and come earlier in the module. In the course outline, "Features of Claude" sits between the Retrieval Augmented Generation module and the Model Context Protocol module.